Two weeks into the job, a junior lawyer sees a term outside the team's usual range and can't tell whether she may approve it or must send it up, or to whom.

The Escalation section of the practice profile in Anthropic's commercial-legal plugin (claude-for-legal repository) answers that. It is a table of who can approve, what they can approve without escalation, whom they escalate to, and by what channel:

```markdown
| Can approve | Without escalation | Escalate to | Via |
|---|---|---|---|
| [Junior] | [their threshold] | [You] | [Slack/email] |
| [You] | [your threshold] | [GC] | [method] |
| [GC] | [GC threshold] | [Business owner] | [method] |
```

Below the table come any dollar thresholds the team mentioned and a list of automatic escalations that apply regardless of dollar value, such as unlimited liability or unfavorable IP. She should check that list as well as her own row, since a small deal can still trigger it.